**What can leak or persist through a hosted browser service**

Everything Claude viewed and typed in a browser session may exist a second time, as a recording made by the browser provider and held under that provider's retention terms. Secrets can also escape through ordinary output: an error message, a log line, or a tool result should never include the provider's API key or the session's connection URL, since that URL may carry a key. Both points apply when a hosted browser sits behind the browser toolset, which is in beta in Claude's Python and TypeScript SDKs.